`order_by` and `order` lost their effect on the Claude Managed Agents memory listing under the `agent-memory-2026-07-22` beta header, which was added on July 2, 2026. The affected request is:

```http
GET /v1/memory_stores/{memory_store_id}/memories
anthropic-beta: agent-memory-2026-07-22
```

With the header, both parameters were ignored and the server returned memories in a stable order of its own definition. Pagination was affected as well. A page cursor issued without the header isn't valid with it, so a client that adopts the header restarts from the first page.